**`claude-3-5-haiku-20241022`: status?**

*Claude API. Alive or dead, since when, and what do I swap in?*

That ID is Claude Haiku 3.5, and it is retired. Anthropic announced the deprecation on December 19, 2025, and the retirement on the Claude API followed on February 19, 2026. Requests to a retired model fail, and on the Messages API the failure is a 404 `not_found_error`. Swap in `claude-haiku-4-5-20251001`, which is the recommended replacement. If you also run Claude on a partner-operated platform, meaning Amazon Bedrock or Claude Models on Google Cloud (Google managed), check that platform's model table, because partners set their own retirement schedules.